Chen, a site reliability engineer, wrote a quick cleanup note for a Linux staging host: find the process called `server`, kill it, and move on. A colleague followed the note and found a long test command still running afterward.

The `server` process is the helper that Claude Desktop installs for SSH sessions, which run Claude Code on a remote machine. When removing these programs from a Linux or macOS machine, the order matters. If a `server` process ends first, a command that Claude Code is running can keep running.

With Desktop quit on the user's computers, Chen should log in as that user and list the processes:

```bash
pgrep -fl "$HOME/.claude/remote/"
```

He runs `kill` with the PID of each Claude Code process, then reruns `pgrep` until no Claude Code process appears. Only then does he run `kill` with the PID of each `server` process.